**How much plumbing can a shipping-quote service hand off?**

A freight broker's Go service gives a Claude Managed Agents agent a custom tool, a function that the broker's own code executes, to price shipments. The team maintains code that spots each call, runs the function, posts the result and recovers from disconnects.

The Go SDK's session tool runner, created with `client.Beta.Sessions.Events.NewToolRunner`, covers those jobs. It runs allowed custom tool calls, sends their results to the session and reconnects.

Two jobs stay with the team. The runner sends no tool confirmations, and it doesn't show the agent's messages. It therefore runs beside the service's own event loop, which sends the user message, prints the agent's replies and confirms or denies paused calls. The team should use the latest SDK, since an older runner can run a denied call.